**Payload diff procedure, step by step**

A payload diff pinpoints a Claude API prompt-cache invalidator in four steps:

1. Log the full JSON body of several consecutive requests.
2. Strip every `cache_control` marker.
3. Compare each request with the one right after it.
4. Find the first remaining difference inside the region both requests share.

That difference is the invalidation point. The newly appended turn at the end of a growing conversation is expected to differ and is ignored.